**Q: What error codes can the code execution tool return in the Claude API? Writing a switch statement.**

There are four. When the `content` of a `code_execution_tool_result` block in a Messages API response has `type: "code_execution_tool_result_error"`, its `error_code` is one of these strings:

- `invalid_tool_input`
- `unavailable`
- `too_many_requests`
- `execution_time_exceeded`

This error object holds only `type` and `error_code`, so your switch has no `error_message` to fall back on. The list belongs to `code_execution_tool_result_error` specifically. The related bash error (`bash_code_execution_tool_result_error`) adds `output_file_too_large`, and the text editor error (`text_editor_code_execution_tool_result_error`) adds `file_not_found`, so a switch shared across all three needs those extra cases.